**Q: Our Claude Code marketplace passes `claude plugin validate` with no errors. I've been telling the team that means every plugin in it is guaranteed to install. Is that safe to say?**

That promises too much. A passing `claude plugin validate` run doesn't rule out errors that appear later, when a plugin is installed or loaded. One example is a failure to fetch the plugin's `source`, the field in its `marketplace.json` entry that says where Claude Code gets the plugin.

To find these problems, install the plugins from your marketplace as well as validating the file. Then run `claude plugin list`, which shows any plugin that failed to load together with its error.